**Q: Planning a 100K-token generation in one Claude API request. Can Claude Haiku 4.5 do it?**

Claude Haiku 4.5 can't, because its maximum output is 64K tokens. Claude Opus 4.5 has the same 64K cap.

These models allow up to 128K output tokens:

- Claude Fable 5.2, 5.1 and 5
- Claude Mythos 5.2, 5.1, 5 and Mythos Preview
- Claude Opus 5.6, 5.5, 5, 4.8, 4.7 and 4.6
- Claude Sonnet 5.6, 5.5, 5 and 4.6
- Claude Haiku 5.5

Claude Haiku 5.5 therefore fits your job. Keep in mind that `max_tokens` counts thinking and text together, so whatever Claude spends on thinking comes out of the same total as your 100K of text.